A request that lists local sessions through the Claude Compliance API identifies its caller with a compliance API key. In the curl example for `GET /v1/compliance/apps/sessions/local`, the key travels in an HTTP header made of the word `Bearer`, a space, and the key itself:

```bash
-H "Authorization: Bearer $ANTHROPIC_COMPLIANCE_API_KEY"
```

The key is not typed into the command. The shell fills it in from an environment variable, so that variable has to be set before the command runs. The header is `Authorization`, and the variable is named `ANTHROPIC_COMPLIANCE_API_KEY`.